A patient advocate reading a pain trial's draft protocol raises two questions. Will participants see their own scan results? And if someone takes extra relief medicine during the study, when are their outcomes measured?

Both are covered by Section 8.1, Efficacy Assessments, in the FDA clinical protocol template that ships with the clinical-trial-protocol skill in the anthropics/healthcare GitHub repository. The template asks the protocol to discuss the results of any study-specific procedures that will be provided to the participant, giving radiographic or other imaging and laboratory evaluations as examples.

It also asks the protocol to address, if applicable, when endpoints will be assessed with respect to dosing of rescue medication. Rescue medications are those that may be provided during the study as "rescue therapy." The template leaves the actual answers to the study team and asks that the protocol state them.